Mid-conversation system messages required no beta header, according to an availability statement dated July 15, 2026 that corrected earlier notes. The models named were Claude Fable 5, Claude Mythos 5, and Claude Opus 4.8. The platforms named were the Claude API, Claude in Amazon Bedrock, and Claude Models on Google Cloud (Google managed).